**Writing a brief section that fits the case theory**

When a litigator wants part of a brief written in the team's house style, with each argument connected to the theory of the case, each factual statement cited and each case checked, Claude Cowork has a skill for the job. It ships with the Litigation Legal plugin and is invoked as `/brief-section-drafter`.